**The economics of measuring Claude API latency**

Comparing many latency changes on an eval costs money and time, so a measured search treats its budget as something to plan. The first figure is produced before any request is sent. It draws on the current Models Overview and Pricing documentation, applied to token counts taken from the project's logs or code, and it is presented as a range and called an estimate.

From the approved budget, enough is first held back for the final re-run: one fresh full pass over the eval and two rounds of removing each kept change once. What is left may not cover the plan, and in that case a fixed priority applies. The single-request, log and count routes go first, led by caching. Next come three stages on model configurations, meaning combinations of model, effort and thinking: the quick first pass, the first full pass of those still in, and their later passes. Changes measured alone on the eval follow, ranked by expected saving. Combinations of changes are funded last. Spending halts at whichever stage exhausts the money.

A small budget brings two further habits. The search opens with anything that lowers the price of later runs; caching is the example where input tokens dominate what a run costs. And when a pass must get cheaper, it runs fewer tasks. The baseline, the current setup running side by side with the candidates, is never removed.

Some budgets cannot reach a final re-run at all. The user hears that at the start, and the report offers directions with rough sizes, marking which are solid, which are hints, and what it would cost to settle each.